**Writing a debrief brief when plugins are admin-managed**

A recruiter may open Claude Cowork to prepare an interview debrief and find that an admin controls plugins and the recruiting one isn't available yet. There's no need to wait. Pointing Cowork at a folder with the scorecards, rubric and interview plan and then sending the debrief prompt still produces the brief. The missing piece, the Human Resources plugin, is an optional starting point for this workflow.